To mark slow tools, the developer of a language-learning app added "(background)" to the description of her lesson-audio generator. The loop still sits blocked until the audio is ready.

On the Claude API, nothing in a tool's definition makes it async. Async tools, available on models that support them, work call by call: a call turns async when its first result is a running result, a `tool_result` with `"status": "running"`.

```json
{
  "type": "tool_result",
  "tool_use_id": "toolu_01",
  "content": "Started job 12. The lesson audio is still generating.",
  "status": "running"
}
```

The audio itself follows in a later result. Two limits apply. Only a call to a custom tool can be async. And if Claude's response also called a dictionary tool, that call's answer goes in the same message as the running result. The request also needs the wait tool (`wait_20261101`) in `tools`.